**Why a normal-looking response may have an `id` you can't continue from**

With server-side fallback on the Claude API, a request can succeed and return an ordinary response that still can't be used to carry a threaded conversation forward. This happens when a fallback model, not the model you requested, produced the answer. The API left that turn unstored, so a request like the following can't build on it:

```json
"thread": {"type": "continue", "previous_message_id": "<previous id>"}
```

The cause is a rule of message threads (beta): each thread keeps one model.